The product manager of a houseplant-care app wants to browse what the agent has stored and what has been set up to run. The developer worries about a stray click stopping or erasing something.

On Claude Models on Google Cloud (Anthropic managed), `roles/claude.viewer` fits. For these resources it holds only read permissions:

- Memory stores: `memoryStores.get`, `memoryStores.list`
- Deployments: `deployments.get`, `deployments.list`
- Dreams, a research preview feature that requires requesting access: `dreams.get`, `dreams.list`

Every other permission on them, such as create, update, archive, delete, run, pause, unpause or cancel, needs `roles/claude.user` or `roles/claude.admin` among the predefined roles. If the manager's identity calls `POST /v1/deployments/{deployment_id}/pause` or `DELETE /v1/memory_stores/{memory_store_id}`, Google Cloud returns HTTP 403. The developer grants the Viewer role on the Google Cloud project.